**Q: I assumed the MCP Connector option in Claude Tag was a general "log in with OAuth" button for any service. My provider isn't in the picker. What am I missing?**

The **MCP Connector** credential type is narrower than that, and it can't connect other OAuth APIs. Its picker offers a fixed set of providers plus the remote MCP connectors that your organization has added on claude.ai.

For the entries it does offer, an admin signs in once and the agent acts as that account. Remote MCP connectors added on claude.ai can use fixed headers instead of a sign-in. If your provider's API authenticates with server-to-server OAuth, look at the **OAuth 2.0 JWT bearer** and **OAuth 2.0 client credentials** types for a custom connector.